**How do I give commands more time in all of my Claude Code cloud sessions?**

*Two minutes is too short for our test suite, and I'd rather not remind Claude in every prompt.*

Set the timeouts on the cloud environment itself. Add `BASH_DEFAULT_TIMEOUT_MS` and `BASH_MAX_TIMEOUT_MS` to the environment's environment variables to raise the command timeouts for that environment's sessions. Both variables take milliseconds, not seconds or minutes. To make 10 minutes the default, use:

```bash
BASH_DEFAULT_TIMEOUT_MS=600000
```

Without these variables, an Anthropic-hosted environment uses the Bash tool's defaults, under which Claude waits 2 minutes for a foreground command and can ask for up to 10 minutes.